**Q: Turn-scoped system messages in the Claude API: beta header needed? And where are they written up?**

Yes, turn-scoped system messages have their own beta header. They are documented together with mid-conversation system messages, the feature that lets you append a system message partway through a conversation on models that accept it. The shared page is `https://platform.claude.com/docs/en/build-with-claude/mid-conversation-system-messages.md`. Take the header name from there, and check the list of accepting models while you are on the page. If your application relies on prompt caching, the same page describes the effect on the prompt cache, which is worth reading before you add these messages to long cached conversations.